# Design note: keeping version-controlled Claude configuration accurate

**Context.** Our repository holds the intended state of our Claude Managed Agents agents and our Claude Tag Access bundles. Changes from late 2026 shape how we apply it.

**Agent definitions with fast mode.** Fast mode was removed for Claude Opus 4.8 on November 30, 2026. The model is still available, but `claude-opus-4-8` with `speed: "fast"` returns an error. Each affected definition gets one of two edits: remove `speed`, or switch to Claude Opus 5.5 and keep `speed: "fast"`. We also check the Claude Opus 4.8 fallback entry wherever fast mode requests can fall back to it.

**Applying the edit.** For an agent that stays on Claude Opus 4.8, the update sends a `model` object without `speed` that repeats the settings we want to preserve, so the repository records those settings in full. Each update produces a new agent version. Rollout is a second step, using the same changes as when a model is retired.

**Access bundles.** The Claude Tag API added endpoints on December 3, 2026, to read and replace the GitHub repositories and the plugins in an Access bundle. They were in beta for Claude Enterprise organizations, with the `experimental-claude-tag-2026-10-21` beta header. Our job reads the current contents and compares them with the repository before replacing anything.

**Terraform reach.** At its December 3, 2026 beta launch, the Claude Platform Terraform provider managed many of its resources on Claude Platform on AWS and on Claude Models on Google Cloud (Anthropic managed). On Claude Managed Agents on Amazon Bedrock it managed agents, memory stores and memories, so our modules are written per platform.